Every Monday, a neuroscience postdoc named Idris skims journal alerts for new papers, and every time he opens Claude he retypes a summary of his project. He also has no idea whether each new model release matters for him.

"AI Fluency for Scientists (beta)", a Claude Academy course for life scientists, has learners build three things that answer these complaints. The first is a workspace where Claude already knows their research, so Idris can stop explaining it. The second is an agent that finds the new papers in their field and reports every week, which covers his Monday routine. The third is a five-task benchmark, a set of his own tasks that shows whether a new model is better at his work. He builds them while taking the course's 40 lessons, which need no AI experience.